**Q: My Claude project holds far more text than the context window allows. How is Claude answering from it? It can't be reading everything each time.**

It isn't loading everything. Your project is running with retrieval augmented generation (RAG), a paid-plan feature (Pro, Max, Ultra, Team, and Enterprise) that activates automatically when project knowledge approaches or exceeds the context window limit.

With RAG enabled, Claude has a **project knowledge search tool**. When you ask a question, Claude uses that tool to search your uploaded documents and retrieve only the most relevant information needed for the answer. This replaces loading all project content into memory at once, and it is what lets a project store up to 10x more content. You'll see Claude using the tool when it needs to find something in your files.